**`main.log`: pinned proxy and agent proxy lines**

`main.log`, in the logs directory of Claude Desktop on 3P (third-party inference), shows which proxy is in effect. When a key from managed configuration pins the proxy, startup records this line, or `pinned to PAC script at …` for a proxy auto-configuration script:

```
[egress-proxy] pinned to fixed proxy at proxy.example.com:8080; OS proxy settings ignored
```

The proxy handed to the agent (the Claude Code engine that runs sessions) is logged the first time and whenever it changes, for example:

```
Resolved system proxy for Code sessions: http://proxy.example.com:8080
```